On the first of each month, data engineer Samuel exports Claude spend per cost code by hand and uploads it to the company warehouse. He'd rather schedule it.

The usage and cost reports in the Analytics API return spend grouped by project tags, the beta Claude Enterprise feature that labels projects with codes. The organization turns on the Analytics API, and the Primary Owner creates a key with the `read:analytics` scope. For a tag named `cost_code`, the call is:

```
GET /v1/organizations/analytics/cost?starting_at=...&ending_at=...&time_bucket_width=1d&group_by[]=tags.claude_project[cost_code]&limit=1000

Header: anthropic-beta: analytics-usage-cost-2026-08-24
```

Daily buckets (`time_bucket_width=1d`) cover up to 31 days per call, enough for a full month. Each call returns up to 1000 rows, so he keeps paging while `has_more` is true. Tag filter text travels in the URL and may appear in request logs. The API is in beta, so paths and names may change.